Malik, a QA lead at a grocery delivery company, is watching his team's assistant being changed one piece at a time. He wants to know what happens between one change and the next, so that nothing moves forward unchecked.

The `/review-commerce-agent` command of the commerce-builder Claude Code plugin (repository anthropics/commerce-agents) converts an existing agent one row of its conversion table at a time, and it sets three steps after each row:

1. The eval suite runs.
2. Turn two of a conversation shows cache reads. The commerce-prompt-caching skill says where to find them.
3. The decision record is updated. This is the `## Commerce agent decision record` section of the project's `CLAUDE.md`, which `/add-commerce-flow` and `/author-commerce-evals` read.

These steps repeat after every converted row. If Malik's team picks four rows, he should see four eval runs, four cache checks, and four record updates.